**Plugin (Claude Enterprise Plugins API)**

A plugin, as the Plugins API uses the term, is a package that extends Claude for the members of a Claude Enterprise organization. Six component types can appear in one: skills, commands, agents, hooks, MCP (Model Context Protocol) servers and CLIs. A single plugin may hold any combination of them, such as one skill alongside one MCP server. Every plugin has a name, and that name is unique within its marketplace, the container that holds the plugin. The Plugins API is available to Claude Enterprise organizations only.